**business-profile (OG Ads Manager)**

`business-profile` is a component of OG Ads Manager, a plugin listed in the Claude marketplace. It covers Google Business Profile, the Google Maps listing of a business, with Opus Growth. According to the plugin's listing, its scope includes locations, details, hours, categories, services, photos and videos, posts, reviews and replies, verification and performance insights.